**Just installed Anthropic's Sales plugin. What should I reach for first, and what helps with mornings and calls?**

Four skills from the "Your day" group of Anthropic's Sales plugin (anthropics/knowledge-work-plugins) cover this.

`setup` is the first-run skill: it shows what's connected and what each tool unlocks, learns how you write, and renders a starter dashboard. `daily-briefing` gives a morning rundown of today's meetings with account context, deals closing soon, customer emails waiting and top actions.

Before a call, `call-prep` produces a brief with attendees, account history, prior call context, open opportunity status and discovery questions. Afterward, `call-summary` turns a transcript or your call notes into a follow-up email draft, a team summary and proposed CRM updates.